# When an intermediary alters a streamed response in Claude Code

A proxy or gateway between Claude Code and the model provider can damage a streamed reply on its way back. Two messages point to this problem, and Claude Code treats them differently.

The first is a warning:

```text
Streaming response ended before any complete data was received. Retrying without streaming. If this keeps happening, check any proxy or gateway between Claude Code and your model provider.
```

The stream completed but carried no usable data, so Claude Code re-sends the request without streaming and finishes the turn. The warning is shown once per session and only in interactive sessions. Versions before v2.1.239 made the same retry silently. Every affected request goes out twice, first as the empty streaming attempt and then as the retry. A proxy or gateway that consumes or transforms the response body is the usual cause, and the remedy is to have it pass streaming bodies and their headers through unmodified.

The second message is an error specific to Amazon Bedrock, which streams responses as `application/vnd.amazon.eventstream`. If a successful streaming response reports any other content-type, Claude Code rejects it and does not retry:

```text
Bedrock streaming response has content-type "text/event-stream"; expected "application/vnd.amazon.eventstream".
```

This means that a gateway or proxy between Claude Code and Bedrock is transforming the body or its `Content-Type` header. A common culprit is an intermediary that re-emits the stream as server-sent events. Configure the gateway so that the `InvokeModelWithResponseStream` response body and its `Content-Type` header arrive unchanged. Before v2.1.208, this misconfiguration appeared as `API Error: Truncated event message received`, and only after the whole response had been buffered.